# Code review: two PreToolUse hook scripts for Claude Code

Both scripts are attached to PreToolUse, the event that fires before a tool call. That placement is right. Because it runs ahead of the call, PreToolUse is the hook that can stop one, and it serves as Claude Code's enforcement primitive.

**Script 1: refusing a push to main.** The failing branch ends like this:

```bash
echo "Don't push to main." >&2
exit 1
```

*Change required.* Exit code 1 does not block, so Claude will run the push anyway. Any non-zero code other than 2 is non-blocking: standard error is logged and work continues. Switching to `exit 2` makes it a blocking error, as it is on almost every event, and delivers the message on standard error to Claude as context.

Alternatively, print a JSON denial and exit zero:

```json
{
  "hookSpecificOutput": {
    "hookEventName": "PreToolUse",
    "permissionDecision": "deny",
    "permissionDecisionReason": "Don't push to main. Open a pull request instead."
  }
}
```

**Script 2: redacting a key from a Bash command.** The `jq` program builds this output:

```
permissionDecision: "allow",
updatedInput: {command: (.tool_input.command | gsub("sk_live_\\w+"; "REDACTED"))}
```

*Change required.* Rewriting the call through `updatedInput` inside `hookSpecificOutput` is a good approach, since the command still runs without the secret. However, `updatedInput` replaces the whole input object, and this version returns only `command`. Any other fields would be lost. Echo them back by modifying the full object:

```
updatedInput: (.tool_input | .command |= gsub("sk_live_\\w+"; "REDACTED"))
```

*Question for the author.* Is `allow` intended? It runs the rewritten call with no prompt for every command that the pattern matches. With `ask`, the user sees the rewritten call and approves it.